HIPAA status for the Claude memory tool is one word: "Eligible". No details and no qualifier accompany it. The memory tool gives Claude a directory of files that persist across conversations, stored by the developer's own application. Its other data handling status, zero data retention, differs in carrying a condition: it is eligible, but restrictions apply to Covered Models. Both statuses concern `/v1/messages` requests that use the `memory` tool.